Ten top-level fields describe each investigation request, or Safety Case, in Enterprise Frontier Safeguards (beta). They are `schema_version`, `id`, `status`, `created_at`, `updated_at`, `workspace_id`, `policy_categories`, `enforcement_action`, `transcripts` and `derived_data_object_keys`. The two times are UTC. The last field holds object keys for extra files that Anthropic adds about the case, or an empty list. Anthropic's example file has `schema_version` 1, and later versions can bring more fields. On Amazon S3, all of this arrives in the Case bucket as `review-cases/<id>.json`.